**Q: I never install anything I haven't read first. Does Legal Builder Hub let me look through the available community skills and see what's in one before committing?**

It does, through its `registry-browser` skill. Legal Builder Hub is a Claude marketplace plugin for community legal skills, and `registry-browser` searches your watched registries, the ones the plugin is set to follow, for such skills. Matches come back with their descriptions. The browser also offers to show a skill's full `SKILL.md` file before install, so you can read the complete file rather than relying on the short description alone. Saying "browse" or "search skills" is among the ways to trigger it.